The icd10-cm-skill, part of Anthropic's Claude for Healthcare plugin, states that a correctly coded outpatient encounter is short, usually 1 to 4 codes. It treats a longer draft list as a sign that the patient's problem list is being coded rather than the encounter. The fix it prescribes is to cut anything that wasn't actually evaluated, managed or treated at that visit.